**Writing a plugin's installation setting after Ruby SDK 2.21.0**

Writing a plugin's installation setting uses one name both inside and outside beta: `update`. The beta method and the CLI command were previously called `set`, and the rename came on 2026-12-14 with version 2.21.0 of the Anthropic Ruby SDK. Plugins and plugin marketplaces gained non-beta support in the same version, and the beta plugins calls dropped a header the API had stopped requiring, `ce-plugins-2026-09-01`.